A man's elderly mother has stopped driving. She finds phone apps confusing and would much rather talk to a person when she books a ride or has a problem.

Lyft Silver is built for riders like her. It is a Lyft service for older riders that pairs a simplified app experience with dedicated one-on-one human support. Trained agents provide high-touch onboarding, meaning close personal help with getting started, and there is a direct phone line. The program is tied to Lyft's use of Claude in customer support: Lyft reinvested its savings from Claude in programs like Lyft Silver. According to Anthropic's Lyft case study, routine tickets would have consumed the resources for such a program before Claude, and this kind of service would not have been possible at the previous volume.